Suppose a test run takes minutes and you want Claude to keep working in the meantime. Your application sends back a `tool_result` block whose `status` is `"running"`, which leaves the call open until a final result follows. So that Claude has a way to pause when only the pending outcome remains, your `/v1/messages` request also lists the wait tool under `tools`. Running results and the declared wait tool together are how the Claude Messages API feature called async tools is used, on the models that support it.